A gap between the start of a thinking block and any visible summary text is expected when streaming from Claude Opus 5.6 or Claude Sonnet 5.6 on the Claude API. Both models send a summary once the block is complete, and none while it is in progress. A TypeScript client can show a placeholder during that interval. The behavior applies to requests that opt in to summaries with this setting:

```typescript
thinking: { type: "adaptive", display: "summarized" },
```